**I filtered the Compliance API's remote session list by a colleague's user ID, and the agent sessions have vanished from the results. Bug?**

That is how the filter works. On `GET /v1/compliance/apps/sessions/remote`, which lists Cowork sessions running in Anthropic-managed cloud environments, `user_ids[]` matches the user who owns the session. A session owned by an automated agent has no owning user to match, so agent-owned sessions are excluded whenever `user_ids[]` is set.

The filter takes 1 to 10 user IDs per request:

```
GET /v1/compliance/apps/sessions/remote?user_ids[]=<user_a>&user_ids[]=<user_b>
```

To see agent-owned sessions, leave `user_ids[]` off the request. Those sessions are the entries whose `agent_id` is set.